A Core Maintainer of the Model Context Protocol (MCP) worries that release know-how lives in one person's head. Each new coordinator would have to start cold, and a sudden departure mid-cycle would leave nobody in charge.

The release manager rotation in SEP-3398, the MCP release cycle proposal accepted 2026-10-14, covers both worries. A manager spends one cycle as secondary and becomes primary for the next one. Core Maintainers choose the incoming secondary before planning for the following release begins.

When a manager becomes unavailable, the Core Maintainers fill the seat the same way it was filled originally: a Maintainer self-nominates and needs affirmative votes from more than half of all eligible Core Maintainers. They then record the revised assignments.